*Asked by a worried app owner:* Claude Sonnet 5.5 is labeled "legacy" now, so I guess it's already shut off or about to be? How would I even check?

**Answer:** Claude Sonnet 5.5 has not been shut off. Its status is Active (legacy), it is still available, and its retirement is set for not sooner than September 28, 2027. Anthropic does suggest considering a migration to Claude Sonnet 5.6, the current Sonnet model.

To check this for any model, use the "Model deprecations" page on Claude Platform:

https://platform.claude.com/docs/en/about-claude/model-deprecations

It gives the lifecycle status and the retirement commitments for every Claude model, so the same page answers the question for other models your app calls.